A graduate student preparing to score a ticket sorter keeps a typed list of category names at the top of his notebook, and it has drifted out of step with his data twice. He also passes whole records around when he needs only questions and answers. The Python code in the Claude Cookbook guide "Classification with Claude" (May 19, 2024) avoids both problems. It derives the category names from the training data itself, and it splits the 68-example test set into `X_test`, the ticket texts, and `y_test`, the expected labels.

```python
labels = list(set(train_df["label"].unique()))

X_test = [example["text"] for example in data["test"]]
y_test = [example["label"] for example in data["test"]]
print(len(X_test), len(y_test))
```

Here `train_df` is the pandas DataFrame read from the training file, and `data["test"]` is a list of dictionaries with "text" and "label" keys. On the guide's insurance data, the final line prints `68 68`.